**Keeping a tool out of Claude's initial system prompt**

A tool defined in a Claude Messages API request can be held back so that it does not appear in the system prompt at the start. Such a tool has just one way of being loaded: tool search has to return it via `tool_reference`. The field that produces this behavior is `defer_loading`, an optional boolean set on the tool's entry in the `tools` array:

```json
"defer_loading": true
```